# Decision guide: keep or turn off Allow Auto mode

Administrators of Claude Desktop on 3P with the Claude API as provider have a choice to make before February 16, 2027, at 10 AM Pacific Time (18:00 UTC). At that time, Claude Code's built-in safety check ends for all organizations. That check reviews Claude's Auto mode actions when the model provider doesn't. The setting to decide on is **Allow Auto mode**, whose key is `autoModeEnabled`.

**The provider reviews actions for the models your users can select.** Auto mode can stay on. Sessions that receive the provider's review work as before once the built-in check is gone. Every device still needs Claude Desktop 19.9903.1 or later.

**The provider doesn't review actions for a model that users need.** If this is still true by the time the built-in check ends, turn off **Allow Auto mode**. With Auto mode left on, an action that needs a review and doesn't get one waits for a user's approval or doesn't run.

**You rely on `CLAUDE_CODE_AUTO_MODE_SERVER` set to `0`.** A request for the provider's review describes the session, with details such as folder paths and a user name. If you use this variable to stop Code sessions from sending those details to the provider, it won't do that job after the deadline, because sessions will ask for the review even when the variable is `0`. Turn off **Allow Auto mode** before the check ends.

## What turning it off affects

The setting removes Auto mode from the Claude tab and from the Code tab, so users lose the mode in both places. The removal takes effect for each user once that user quits and reopens Claude Desktop, so include the restarts in your schedule.